**Q: If I remember correctly, the chart on page 1 of an initiating-coverage report is the stock price plotted against an index. Can you confirm that for Anthropic's skill?**

That is correct. In the chart list of the initiating-coverage skill, part of the equity-research plugin in Anthropic's financial-services repository, chart_01 is Stock Price Performance. It is a line chart that shows the stock price over time against a market index, covering 12-24 months. The skill lists it as the only chart in the Investment Summary group and states that it is used on page 1 of the final report. It counts among the 25 required charts that Claude creates in Task 4 (Chart Generation), and the chart index names its file `chart_01_stock_price_performance.png`.